The Constant Contact app for Claude includes five address tools, according to its Claude marketplace listing:

```
getPhysicalAddress
putPhysicalAddress
addPhysicalAddress
retrieveEmailAddresses
addAccountEmailAddress
```

The first three names concern a physical address, and the last two concern email addresses. Together they make up five of the app's 14 listed tools.